**How to build and revise the deck in `k12-check-for-understanding`**

These steps are the instructions that Anthropic's `k12-check-for-understanding` skill (in the `anthropics/k12-teacher-skills` repository) gives Claude when a short math check is to be projected as Claude slides.

1. **Start from the Slides type.** Claude creates the deck from the Slides type and uses the topic of the check as the title. From there, the Slides type's own instructions govern how the deck is written and formatted.

2. **Place one item per slide.** An item is one question in the check. Its slide shows the prompt, a figure if the item has one, and the choices. The text and figure must be big enough for a student at the back of the room to read.

3. **Leave everything else off.** Answers do not go on the deck, and neither do notes meant for the teacher.

4. **Script the exact figures.** When a figure has to be exact, Claude draws it with a short Python script, using matplotlib or plain SVG.

5. **Write alt text that does not solve the item.** The figure's alt text follows the rule the skill sets for a figure's `<desc>`: it gives enough to work the item and never does the item's work.

6. **Hand over the links.** The teacher receives the links in plain words. Claude is told not to talk about tools or formats while doing so.

7. **Revise narrowly.** A revision touches the affected slide and the matching place in the teacher guide. Nothing else in either document changes.